`DELETE /v1/organizations/rbac_groups/{rbac_group_id}`, the Claude Enterprise Admin API endpoint for deleting a group, does not remove anyone from their organization. The group's members stay organization members. Two things change for them: they lose the permissions granted by the roles attached to the group, and if the group had a spend limit, that limit no longer applies to them.